Before reading any output, a simple Ruby script can pause until its Claude API Message Batch completes. The approach is to fetch the batch again and again with 60 seconds between checks, moving on once its `processing_status` equals `:ended`. That value has to be written as a Symbol, since the String `"ended"` never matches and the loop wouldn't exit. The Claude Ruby SDK call that does each fetch is `client.messages.batches.retrieve(batch.id)`.

```ruby
sleep 60 until client.messages.batches.retrieve(batch.id).processing_status == :ended
puts "Batch #{batch.id} has ended"
```